**Why a one-hour watch ends after 30 minutes**

Requesting 3600000 ms for a background watch in the TypeScript Agent SDK is accepted, as that is the highest allowed value, but the watch stops after 1800000 ms, the longest effective deadline. Leaving the value out gives 300000 ms. Claude gets a single notice when time runs out and can open another watch if one is still needed.

```typescript
const input: MonitorInput = {
  description: "Watch server output",
  timeout_ms: 3600000, // shortened to 1800000
  command: "tail -f server.log"
};
```

The setting is `timeout_ms` on the built-in `Monitor` tool.